**`tool_use` and `tool_result` as normalized shapes**

In Compliance API local session transcripts, which Claude Enterprise organizations retrieve for sessions run on users' machines, `tool_use` and `tool_result` are the common shapes for tool activity. MCP tool calls and results are normalized into them, and so are most server tool calls and results. A block of any type other than `text`, `tool_use` or `tool_result` is not returned in its own form. It appears as a placeholder reading `[<block type> content not shown]`, for example `[image content not shown]`.